`createMeeting`, `updateMeeting` and `getMeeting` are the Node.js helpers in the Zoom plugin's meeting lifecycle examples for creating, changing and reading a Zoom meeting. All three call the Zoom REST API with `fetch` and treat failures alike. When `response.ok` is false, the helper parses the response as JSON and throws an Error whose text includes the API's `error.message`. The version in `createMeeting` reads:

```javascript
if (!response.ok) {
  const error = await response.json();
  throw new Error(`Failed to create meeting: ${error.message}`);
}
```